**The `scope` field of a `wag` credential**

`scope` (`Scope` in C# and Go) lists the OAuth scope values, separated by spaces, that a `wag` credential requests for workload authorization grants, a beta feature of Claude Managed Agents. An example value is `tickets:read`. The field has two ceilings, 16 values and 512 characters, and scopes that Anthropic reserves are excluded from it.